**Still reaching your rewind code after an error**

A session that ends badly in the TypeScript Claude Agent SDK can leave you holding usable restore points. If it ended with an error result, your message loop collected the session ID and checkpoint UUIDs before the exception. A connection or process failure produces no result message at all, so check that the values exist before rewinding. The exception needs a `try`/`catch` around the loop, since a single-shot `query()` throws once it has yielded an error result.

```typescript
try {
  for await (const message of response) {
    if (message.type === "user" && "isReplay" in message && message.isReplay && message.uuid) {
      checkpoints.push({
        id: message.uuid,
        description: `After turn ${checkpoints.length + 1}`,
        timestamp: new Date()
      });
    }
    if ("session_id" in message && !sessionId) {
      sessionId = message.session_id;
    }
  }
} catch (error) {
  console.error(`Session ended with an error: ${error}`);
}
```